Two versions of the same "mark your references" prompt live in a moving company's quote assistant. One is for packing rules loaded up front, and the other is for truck policies fetched by a custom tool mid-conversation. Keeping them in step has become a chore.

Neither is needed once both kinds of material are sent as `search_result` blocks in the Messages API. These blocks carry a `source`, a `title` and text `content`. With `"citations": {"enabled": true}`, `claude-opus-5-6` attaches citations automatically when its answer uses information from them. The behavior is identical for blocks placed in a user message and blocks returned in a `tool_result`.

Three conditions apply. Citations are disabled by default. All search results in one request must share the same setting. A prompt that asks for only JSON might yield few or no citations. In Managed Agents, `agent.message` events don't include citations.